Amara's travel assistant streams Claude's replies to a web page, and her parser assumes that every incremental update is text to display. After she added tools, some updates stopped matching that assumption and the parser began throwing errors.

She needs to look at the delta type in the Claude API's `content_block_delta` streaming event, which carries an incremental update (a delta) for a content block in the response. According to the Claude documentation used in the July 2, 2024 Claude Cookbook guide on retrieval augmented generation, this event could contain two types of delta: `text_delta` and `input_json_delta`. Amara's handler should determine which type has arrived and give each one its own branch, so that an `input_json_delta` is never processed as though it were a `text_delta`. The count of two reflects the documentation as that July 2024 guide used it.